Two plant systems whose clocks disagree can make unrelated events look linked. A confidently stated false link of that kind is judged worse than having no answer, so when no verified clock alignment exists, correlation is refused. Checks that do not rely on time go ahead, and the report separates what ran from what was refused. This rule belongs to `root-cause-capa`, the defect-investigation skill of the Claude for Manufacturing plugin, which ranks clock misalignment as the riskiest way its work can fail and instructs Claude to detect it.